# How to set up a product comparison in Claude in Chrome

Follow these steps to have Claude in Chrome, Claude's browser extension, read several product pages and build a side-by-side table in a Google Doc.

1. **Check your plan and install the extension.** Claude in Chrome is available to all paid plan subscribers, and it has to be installed before you can use it.
2. **Sign in to Google Docs.** Claude drafts the comparison there, so you need to be logged in.
3. **Identify the candidates.** You have two choices: open each product page in its own tab, or simply tell Claude which products you want compared. Moving between tabs is Claude's job, and you only need to keep everything accessible in the browser.
4. **Consider site-level permissions.** Your permission mode determines whether Claude asks before it visits a new site. For websites you trust, you can grant a site-level permission, and Claude will then work on those specific domains without asking you again and again.
5. **Name the specs you care about.** Without a list, Claude collects everything it finds, and the table can grow wider than you need. This matters most when several products are involved.

A request for laptops could read:

```text
I'm trying to decide between a few laptops and I have the product
pages open in different tabs. Can you look at each one, pull out the
specs, and put them in a Google Doc so I can compare them side by side?

I care most about: processor, RAM, storage, screen size, battery life,
and weight. Let me know which one wins on each category.
```